Link sharing for Claude artifacts on Team and Enterprise plans works when External sharing is on or has been allowed for that artifact. Anyone with the link can then open it, and most artifacts need no Claude account or sign-in. There are three exceptions. Docs and sheets open only for people signed in to Claude, who can only view them. Legacy artifacts shared from a chat also need a Claude account. Some other artifacts show part or all of their content only after sign-in.